**Do I really have to look up my version number and edit JSON just to avoid a downgrade when going to stable in Claude Code?**

No, `/config` can handle it. Open `/config`, change **Auto-update channel** to stable, and pick the option to stay on your current version. Claude Code then writes your current version into `minimumVersion`, the setting that stops auto-updates and `claude update` from installing anything older.

One behavior to remember: if you later go back into `/config` and switch the channel to latest, Claude Code clears that minimum.